**Preparing a local image file for a Claude API request in Python**

An image on disk can be sent to the Claude API as a base64 string inside a message. Three steps produce that string in Python: read the file's raw bytes in binary mode, base64-encode them, and decode the output as UTF-8 text.

```python
import base64

image_path = "../images/tool_use/nutrition_label.png"
with open(image_path, "rb") as image_file:
    binary_data = image_file.read()
base64_string = base64.b64encode(binary_data).decode("utf-8")
```

The Claude Cookbook recipe "Using vision with tools" applies this sequence to a nutrition label PNG and wraps it in a reusable function called `get_base64_encoded_image(image_path)`.